**`.claude/approvals.yml`, the Claude Approvals policy file**

`.claude/approvals.yml` is the policy file that Claude Approvals follows when it reports who still has to approve a GitHub pull request. To find the person who maintains it, see who last changed the file on the default branch. If the **Claude Approvals** check shows a title (the status text beside its name) that you don't recognize, open the check's summary, which gives the cause and the next step.